Testing the connection to a tunneled MCP server is done from inside the Claude Managed Agents session itself. Once the Claude Console has opened the session, ask the agent to use one of the server's tools. When the server is reachable, you should see a tool call and then its result. If the agent can't reach the server, turn to troubleshooting the MCP tunnel. MCP tunnels on Claude Platform are in research preview.